**If someone leaves only a few spaces and a newline in our editor and hits save, does the Claude Tag Bundle end up with no instructions?**

No, the save normally fails. Update Bundle in the Claude Tag API (a beta for Claude Enterprise organizations only) returns `400` for text that isn't empty but has no visible character, and white space alone falls in that group. The only exception is text identical to the Bundle's stored instructions, for which the API skips this check.

If a blank editor should mean "remove the instructions", convert the value to an empty string before you send `instructions`.

Don't carry this rule over to Slack channels or workspaces. Their instructions accept different values, and text with no visible character clears them.